**Q: Reviewing a teammate's Python script for Claude's Usage and Cost Analytics API. No beta header, no paging code, and `limit=10` to "keep just ten rows". Which of these are bugs?**

Only the last one. The missing headers are fine: this beta API requires `anthropic-beta` and `anthropic-version` on every request, and the Anthropic SDK sends both for you. The `ant` CLI does the same. The absent paging code is also fine, because both tools fetch the remaining pages while you read the results.

That automatic paging is why the comment about ten rows is wrong. `limit` sets the page size and nothing else:

```python
rows = client.beta.organization.analytics.usage.list(
    starting_at="2026-09-01T00:00:00Z",
    ending_at="2026-09-08T00:00:00Z",
    group_by=["model"],
    limit=10,
)
```

A `for row in rows:` loop continues past the first page of ten whenever more rows exist. To keep only ten, the script has to stop iterating itself.